**When the agent finished with a user's message**

To learn when the agent in a Managed Agents session finished processing something the user sent, read the `processed_at` timestamp on that event, keeping in mind that it may be missing or null. The same event holds what the user sent in a `content` array made of text, image, document or redacted blocks, along with a unique `id`. In the Claude API's beta Managed Agents sessions, this event has the type `user.message`.